**Q: How would I tell that my project idea is over-specified, going by the Bio-Research plugin's problem-selection skill?**

Use the "Goldilocks Test," the set of diagnostic questions in Phase 3 of the Parameter Fixation Strategy in the scientific-problem-selection skill of Anthropic's Bio-Research plugin. It treats more than two fixed parameters (defining choices such as system, method and application) as too many, and it asks about four warning signs. Are you forcing a technique-application match? Does everything fail if a single assumption fails? Are you more attached to how the work is done than to what it is about? And does the project sound like "Use X to do Y in Z"?